Months ago, a podcast network decided to live with one failing Claude Enterprise security check and recorded that choice. Its developer then dropped the control from the admin portal's watch list, treating the matter as closed for as long as the setting stayed put.

The recorded choice is an accepted risk. While one is in effect on a failing check, the Compliance API Security posture endpoint (`GET /v1/compliance/organizations/{organization_id}/security_posture`) returns an entry like this abridged one:

```json
{
  "id": "directory_sync_enabled",
  "status": "failed_check_accepted_risk",
  "rating": "passed",
  "current_value": "Off",
  "desired_state": "On"
}
```

The acceptance depends on the wording of the current value. If Anthropic rewords a current value, an accepted risk on it is not in effect, and nobody at the network has to change a setting for that to happen. The control belongs back on the watch list, with the portal reading `status` from each new response to see whether the accepted-risk value is still there.